MCP-UI and ext-apps are the two reference implementations named in SEP-1865, the proposal created on 2025-11-21 for MCP Apps, an extension to the Model Context Protocol (MCP). MCP-UI, at https://github.com/idosal/mcp-ui, has client and server SDKs that support the patterns the proposal describes. The modelcontextprotocol/ext-apps repository, at https://github.com/modelcontextprotocol/ext-apps, contains a prototype implementation by Olivier Chafik. SEP-1865 has Final status, and it describes both as they stood when the design was accepted.